**Incident review: replacing a Claude API key took three attempts**

*System:* self-hosted Claude Managed Agents on the development Docker Compose stack, with one terminal for `docker compose` and a second for the `ant` CLI.

**Symptom.** The server's readiness check answered `not_ready`. Such an answer is read by locating the check whose state is `failed`. Here it was `upstream`, which means that the Claude API rejected the Claude API key.

**Attempt one.** Tomás corrected `ANTHROPIC_API_KEY` in `.env` and ran `docker compose up -d` in the Compose terminal. Nothing changed. That shell still exported the old key, and Compose uses a shell's `ANTHROPIC_API_KEY` in preference to the one in `.env`.

**Attempt two.** He ran the same command in the `ant` terminal. There, `ANTHROPIC_BASE_URL` was `http://127.0.0.1:8400`, the server's own address. Compose passed it along, so the server called itself rather than the Claude API. That mistake leaves readiness at `degraded` or makes every turn fail.

**Attempt three.** Back in the Compose terminal, where `ANTHROPIC_BASE_URL` was not set, he cleared the stale key and started the stack again:

```bash
unset ANTHROPIC_API_KEY
docker compose up -d
```

**The branch not taken.** Had the failed check been `database`, the key would not have been the subject. That result means that the database refused the server's login, for instance over a wrong password, or that an open connection to it broke. The output of `docker compose logs -f cma-server` distinguishes the two. If the log reports neither, the next step is to confirm that the server can reach the database.